After a company hackathon, a fintech startup's claude.ai workspace is cluttered with throwaway chats, sample uploads, scratch notes and whole demo projects. A developer wants a tidy-up script and hopes for an undo option.

The Claude Compliance API offers Claude Enterprise organizations four endpoints for this:

- Delete chat, for a chat with its messages and attached files.
- Delete file, for chat files and project files alike.
- Delete project document, for one project document by ID.
- Delete project, for an entire project.

There is no undo. Each successful delete is permanent, with no recovery window, so the script should get its ID list reviewed first. A delete also doesn't always remove all related content: deleting a chat, for instance, leaves the code artifacts that Claude created in it. All four require a Compliance Access Key with the `delete:compliance_user_data` scope.